# Decision guide: choosing a Mobile app restriction option for Claude

Claude Team and Enterprise organizations use the Mobile app restriction setting to choose which Claude Mobile apps work with a member's work account. Start from the outcome you want.

**Members should keep every mobile app.** Choose No restriction. Claude for iOS, Claude for Android, and Claude for Intune all work.

**Members should use only Claude for Intune.** Choose Block unmanaged apps, which blocks Claude for iOS and Claude for Android. Set up Claude for Intune first. It is available for iOS on Enterprise plans, and if it isn't in place, this option leaves users without any mobile app.

**No mobile app should work.** Choose Block all mobile apps, which blocks Claude for Intune along with the other two.

**Members rely on Claude Duet's mobile apps.** These follow the same treatment as Claude for iOS and Android, so either block option blocks them. No restriction is the only option that doesn't.

**A few people need mobile access and the rest shouldn't have it.** This requires an Enterprise plan. Keep the organization at No restriction, because a role can't loosen the organization's setting. Assign a custom role carrying a restriction to a group that contains everyone else, then change each of those people's role to Custom on the Members page.

**You need stronger enforcement.** The setting is a policy control for official Claude apps. Stopping a modified app or a custom client isn't part of its design, and a service disruption may briefly prevent a restriction from applying. Pair it with SSO, device management, and IP allowlisting, which is in public beta on Enterprise plans.